Mythos 5.1 and Mythos 5 are the two Claude Mythos models that an AWS user finds listed for the browser and computer use SDK toolsets, and both are on Amazon Bedrock only. Claude Platform on AWS lists no Mythos model for these beta Python and TypeScript classes, which let Claude operate a browser or desktop through the Messages API. Claude Mythos 5.2 is missing from both AWS lists.